**A dashboard that only displays: the design of tres-recon-gaps**

The TRES Finance plugin for Claude Code, listed in the GitHub repository anthropics/claude-plugins-community, includes a skill named tres-recon-gaps for resolving reconciliation gaps. Its output is a standalone HTML dashboard whose page title reads "Reconciliation Gaps".

The skill's template notes draw a firm line between showing data and changing it. The HTML file makes no HTTP requests and is described as "a pure display interface." Mutations, meaning the operations that actually change data, are all executed by Claude, and only after the user has copied a prompt from the dashboard and pasted it into the chat. Claude already holds an authenticated MCP session, so the browser needs no credentials.

That leaves the clipboard as the link between the page and the chat. When the user clicks an action button, the prompt is copied, the button briefly shows "✓ Copied", and a toast (a notification in the bottom-right corner) appears with this message:

> Prompt copied — paste it in the Claude chat to resolve this gap.

Visually, the page is a dark financial dashboard. The background is `#0d0f12` and surface cards sit on it in `#13161b`. Three typefaces divide the work: Syne sets the headings, DM Sans carries body and UI text, and IBM Plex Mono renders numbers and addresses. All three come from Google Fonts, and system-ui is the fallback when they are unavailable.